# OAuth-protected MCP servers in the Claude Agent SDK

The Model Context Protocol (MCP) is an open standard for connecting AI agents to external tools and data, and its specification supports OAuth 2.1 for authorization. The Claude Agent SDK does not carry out the interactive part of OAuth for you. It never opens a browser for an MCP server, and it runs no interactive sign-in flow.

This matters when a configured server answers with an authorization challenge and Claude Code has no token to send. The SDK then gives the server one of two statuses, `needs-auth` or `failed`. Neither status stops the agent: the run goes on without that server's tools.

A status of `needs-auth` says that Claude Code found no sign-in it could use for the server. There are two remedies. You can sign in from an interactive Claude Code session on the same machine before the run starts, or you can put a token in the server's `headers`.

For the second remedy, your own application completes the OAuth flow and hands the access token to the SDK. In TypeScript:

```typescript
// Implement getAccessTokenFromOAuthFlow for your OAuth provider.
const accessToken = await getAccessTokenFromOAuthFlow();

const options = {
  mcpServers: {
    "oauth-api": {
      type: "http",
      url: "https://api.example.com/mcp",
      headers: {
        Authorization: `Bearer ${accessToken}`
      }
    }
  },
  allowedTools: ["mcp__oauth-api__*"]
};
```

The function `getAccessTokenFromOAuthFlow` is yours to write for your provider. The wildcard entry `mcp__oauth-api__*` permits all tools of the server configured under the name `oauth-api`.